**`POST /v2/meetings/{meetingId}/rtms`**

`POST https://api.zoom.us/v2/meetings/{meetingId}/rtms` starts RTMS (Real-Time Media Streams) for a meeting, according to the RTMS bot example in the Zoom plugin, a partner-built Claude plugin in anthropics/knowledge-work-plugins. The call is optional. It carries a Bearer access token, a JSON content type and a body whose `type` is `meeting`.

```bash
curl -X POST "https://api.zoom.us/v2/meetings/{meetingId}/rtms" \
  -H "Authorization: Bearer YOUR_ACCESS_TOKEN" \
  -H "Content-Type: application/json" \
  -d '{
    "type": "meeting"
  }'
```

The response holds an `rtms_id` and a `status` of `"starting"`.